**Q: Our domain has been stuck on Pending in Claude's SSO setup well past propagation time. How do I confirm the record is published where Claude looks for it?**

Look up your domain's TXT records with a tool such as DNSChecker (dnschecker.org/#TXT). For Claude's domain verification, you want to see a record starting with `anthropic-domain-verification-` at the root, meaning `yourdomain.com` itself and not `www.yourdomain.com` or another subdomain. If nothing shows up there, the record may have been added at the wrong host, or it may not have propagated yet; DNS changes can need 24-48 hours globally. The check is the same for Team plans, Enterprise plans and Claude Console organizations setting up single sign-on.